Daniel administers Claude for an engineering consultancy that has an Enterprise organization. The company directory is already connected to Claude, but a department head asks him what actually happens between the two systems when the directory changes. Daniel inherited the setup from a predecessor and can't give a confident answer.

His question concerns SCIM sync. SCIM is one of the two provisioning options for a team, alongside JIT, and the Claude Help Center explains its sync behavior in the article "How SCIM sync works for Enterprise organizations". The title sets the scope: the explanation is written for Enterprise organizations, which fits Daniel's company. He finds it in the collection "Identity management (SSO, JIT, SCIM)", which deals with single sign-on, provisioning, and directory sync. Setting SCIM up in the first place is the subject of a different article in that collection, "Set up JIT or SCIM provisioning".